A consultant builds an onboarding tool for several client companies. When a new team forms, the tool should let Claude work on that team's code from Slack. She assumes that this step is possible for every client.

The matching feature is repository management for a Claude Tag Bundle, which gives Claude GitHub access wherever it is attached in Slack. It belongs to the Claude Tag API, a beta for Claude Enterprise organizations only. Her assumption fails for one group: organizations with restricted changes can't add repositories to a Bundle. That group includes organizations that store data outside the US.

Narrowing a wildcard is affected too. An `owner/*` entry covers every repository that Claude's GitHub App reaches in that GitHub organization, and replacing it with named repositories counts as adding them. Her tool should treat both operations as unavailable for such clients.